If a request that clears a Slack channel's settings comes back with `runner_pool_restricted`, drop the environment setting from it and resend. Developers meet this in the Claude Tag API, a beta limited to Claude Enterprise organizations, when they want a channel's settings cleared but its sessions and memory preserved. The method is to clear every setting other than a reply mode, which the API doesn't allow you to clear. This procedure is called a channel reset.